**Q: As a Claude Tag channel manager, I assumed I could point my Slack channel at any Claude model I like. Can I?**

Not any model. The **Default model** setting, on the **General** tab of the channel's Configure page, lets you choose only from the models your organization allows. Your choice sets the model that new threads in the channel start on.

If you'd rather not pick one for the channel, choose **Inherit**, which keeps the workspace or organization default.

Channel managers are an Enterprise plan role for members who set up Claude in specific channels without being Owners, so you'll see this card in channels that have been assigned to you. The Configure page opens on claude.ai from the **Configure** link in any Claude reply.